To watch live what a memory curation job reads and writes in Claude Managed Agents, a developer streams events from the session that executes the job's pipeline. The same session's transcript can still be read after the job ends, since a terminal state causes the session to be archived, not deleted. The job is a dream, a feature in research preview, and the session to stream is the one named in the dream's `session_id` field once `status` is `running`.